# The Revenue Model in the initiating-coverage Skill

The initiating-coverage skill belongs to the equity-research plugin in Anthropic's `anthropics/financial-services` GitHub repository. Its Task 2, Financial Modeling, instructs Claude to extract a company's historical financials and build an Excel model with projections and scenarios. One step in that workflow, Step 2 (Model Revenue), carries this flag: "CRITICAL: This is the most important and detailed part of the model."

Step 2 divides the same revenue along three lines. The first view is by product or category and runs to 20-30 rows. The second is by geography and runs to 15-20 rows. The third is by channel, meaning the route through which sales are made, and it is built only if it applies to the company being modeled.

All three views share one time axis. Years run across the columns, beginning with four historical years that carry the suffix "A" and continuing with five projected years that carry the suffix "E". The header row of each template reads:

```
                        2021A   2022A   2023A   2024A   2025E   2026E   2027E   2028E   2029E
```

The expense templates in the following step use the same nine year columns.

Because the product view and the geography view describe the same sales, the skill has Claude test them against each other. Its verification list holds three checks. The total of revenue by product must equal the total of revenue by geography, and both must equal total revenue. All percentages must sum to 100%. Growth rates must be calculated correctly.